Halfway through a server log dump, the text simply stops. An operations engineer is reading the eval report for an incident analysis agent built on Claude, and he needs to know whether the agent's log-fetching tool returned the line that explains the outage.

The cut comes from how the hillclimb eval report is packaged. In the data embedded in `report.html`, tool payloads larger than 24 KB are clipped, and a pointer to the trace file accompanies the clipped content. A tool payload at or under that size is not subject to this clipping.

The truncated view is thus a property of the embed and is no evidence that the tool call failed. To look for the missing log line, he follows the pointer in `report.html` to the trace file for that run.